Priya works on a payments service and has spent a month tuning Claude Code in her terminal. A teammate who prefers IntelliJ asks whether he must rebuild all that setup before he can use Claude Code in a JetBrains IDE.

He doesn't. Claude Code runs on several surfaces: Terminal, VS Code, JetBrains, Desktop, and Web. Each one connects to the same underlying Claude Code engine, so a repository's CLAUDE.md files, settings, and MCP servers work across all five. `CLAUDE.md` is the markdown file in the project root that Claude Code reads at the start of every session, holding things like coding standards and preferred libraries. MCP, the Model Context Protocol, is the open standard that connects Claude Code to outside tools such as Jira or Google Drive. When he opens the repository in JetBrains, its instructions, settings, and MCP servers apply there too.